"I saved the new usage limit two minutes ago and my test laptop hasn't changed." An organization owner at a state agency sends that message to the help desk, convinced that the save in the Claude for Government portal failed.

Two minutes can simply be too soon. Claude Desktop learns about portal configuration changes by re-checking Claude for Government, and it does so on a schedule: about every 10 minutes, and also at each launch of the app. On Claude Desktop versions earlier than 1.46388.1, the periodic check runs about every 30 minutes instead.

The help desk can give the owner two options. She can leave Claude Desktop running and look again after about 10 minutes (about 30 on a version earlier than 1.46388.1), or she can quit and reopen the app so that the launch check runs. Neither option requires pushing anything to the laptop.